Confident statements that the documents don't support lose marks in one company's model evaluations, because its rubrics contain traps designed to penalize them. Each rubric is a set of weighted criteria written by an expert for a single task, and it is applied to the deliverables that AI agents turn out on expert-built test cases rather than on real customer content. This is the grading method used by Box, the Intelligent Content Management platform.